Prompt-length pricing on Claude Haiku 5.5 charges higher prices to a request whose prompt is over 100,000 tokens, and it evaluates every request separately. Two rules follow. First, a cache hit (prompt content retrieved from the prompt cache) does not exempt a request: if the prompt is over the threshold, the higher prices apply even though part of it came from cache. Second, the change is not retroactive, and requests sent earlier keep the prices at which they were billed.